**What Claude's monthly recap shows**

A graduate student suspects that she leans on Claude mostly late at night and wonders whether one day stands out from the rest. She would like something better than her own guess before she rearranges her study schedule.

Claude's monthly recap speaks to both questions. The recap shows how a user works with Claude each month. Anthropic's Claude changelog entry about it pictures the recap on a phone, and the screen includes three items: a headline for the month, the most active day, and the peak hour.

The peak hour bears on her late-night theory, and the most active day bears on her second question. She can open the recap in the iPhone app, the Android app, or on the web, provided she is on a Free, Pro, Max, or Ultra plan with memory turned on.